**Reaching an internal wiki, JIRA or Confluence from Claude Desktop**

Suppose a company runs JIRA, Confluence or an internal wiki behind its firewall and wants Claude Desktop to connect to it. Exposing the system on public infrastructure isn't necessary. A Model Context Protocol (MCP) server running locally on the employee's computer can make the connection, and the same holds for other systems behind the firewall. The installable package that runs such a server is a desktop extension.